**Worked example: a Safety Case with messages that won't load**

A team on Claude Platform on AWS is reviewing a Safety Case through the Safety Cases API and sends three message reads, which are requests to read a flagged message. The first succeeds, and the other two need more work.

The second read returns 404. Because only some reads fail, the team checks the request against the limits on message reads and retries later, knowing the error can be temporary. It persists. The causes shared by all platforms are that the message expired, is no longer flagged, or isn't listed in any of the team's Safety Cases. On Claude Platform on AWS and Claude Models on Google Cloud (Anthropic managed), the message may also have been sent with a user profile, sent before the workspace began using its safety data bucket, or sent before message reads were available on the platform. It may also have no stored copy, which yields either a 404 or no content.

The third read returns 503 on every retry. The workspace has a customer-managed key, so the team checks it and finds nothing wrong. The message turns out to be older than the workspace's use of its safety data bucket, and on Claude Platform on AWS such a message can keep returning 503.

The workspace has a Case bucket, so the team opens the Safety Case file and reads `transcripts[].object_key` to locate each message's Transcript in that bucket. One message has a Transcript. The other has none, and the team investigates it from its own logs. It then responds to the Safety Case before the 7 days run out, a deadline that applies whether or not the reads worked.